**What counts as a fair baseline when I'm judging a setup that combines two Claude models?**

The fair baseline is a curve, not a point. Run the single model across its effort levels, plot score against spend, and require the multimodel configuration to beat that entire curve. A comparison against the default effort alone is not enough.

Get the scores from outcome checks, one written for each task, that confirm the job was done. Typical checks are that the tests pass, the ticket closed, or the row count is correct. Record cost per task beside every score so that each configuration has both coordinates on the plot. Draw the tasks from production logs, weighted like your real traffic.